From the moment you send a message in Claude Code until Claude has finished responding, Claude might call no tools or many, working through the agentic loop of gathering context, acting, and verifying. That whole span counts as one unit, called a turn. Its end is the point at which Stop hooks fire, and many of these units in sequence make up a session.